Getting zero records back from a listing of Claude Academy enrollments has a defined meaning: none of the enrollments, which are members' records in Anthropic's courses on using Claude, count toward your organization. The Admin API endpoint, which Claude Enterprise organizations can call unless HIPAA readiness is enabled, shows this with nothing inside its results array. That array is named `data`, and the response's other top-level field is `next_page`, seen as `null` for a single-page result.